# Onboarding card: add Bedrock support to a project in any SDK language

The Anthropic client SDK reaches Claude in Amazon Bedrock (the Messages API on the `bedrock-mantle` endpoint) through a package or module built for Bedrock. Find your language and run its install step.

| Language | Install step |
| --- | --- |
| C# | `dotnet add package Anthropic.Bedrock` |
| Go | `go get github.com/anthropics/anthropic-sdk-go/v2/bedrock` |
| Java | `com.anthropic:anthropic-java` and `com.anthropic:anthropic-java-bedrock`, version 3.27.0, through Gradle or Maven |
| PHP | `composer require anthropic-ai/sdk aws/aws-sdk-php` |
| Python | `pip install -U "anthropic[bedrock]"` |
| Ruby | `bundle add anthropic`, then `bundle add aws-sdk-core` |
| Rust | `cargo add anthropic --features bedrock`, then `cargo add tokio --features macros,rt-multi-thread` |
| TypeScript | `npm install @anthropic-ai/bedrock-sdk` |

Java, PHP, Ruby, and Rust each list two dependencies, and both belong in the project. PHP and Ruby pair the Anthropic package with an AWS library, while Rust turns on the `bedrock` feature and adds `tokio`.

After installing, construct the client. In C#, the class comes from `Anthropic.Bedrock`:

```csharp
using Anthropic.Bedrock;

var client = new AnthropicBedrockMantleClient(new() { AwsRegion = "us-east-1" });
```

Send messages with `client.Messages.Create(...)`.

Go uses a constructor function that takes a context and a config, and it returns an error to check:

```go
client, err := bedrock.NewMantleClient(
	context.Background(),
	bedrock.MantleClientConfig{AWSRegion: "us-east-1"},
)
if err != nil {
	panic(err)
}
```

The Go method for sending a message is `client.Messages.New(...)`. The region field is spelled `AwsRegion` in C# and `AWSRegion` in Go.